**`resources[]` and memory stores in a Claude API session**

`resources[]` is how a memory store gets attached to a session in the Claude API. A memory store is a named container for agent memories that is scoped to a workspace, represented in the beta API by the `BetaManagedAgentsMemoryStore` object. Attaching it via `resources[]` mounts the store as a directory, and the agent can both read from that directory and write to it.